To stop nagging users, Oscar saves an "always allow" flag keyed on a workflow's name. Then he realizes the server could swap the files tomorrow and the flag would still apply.

SEP-2640, the Model Context Protocol (MCP) Skills Extension (created 2026-04-23, Final), requires content-bound approval instead. Each skill (a directory with a `SKILL.md`) has an entry whose `resources` set lists every file's `uri` and `digest`. A host application that persists a per-skill approval MUST bind it to the set observed when the user approved.

If a later entry from `skills/list` or `skills/get` advertises a different set, because a file was rotated, added or removed, the host MUST treat the approval as revoked and prompt again before loading or executing. Oscar does not need to poll. While the host is acting on the skill, changed content fails verification when read, and a freshly fetched entry triggers the revocation.